**`IZoomVideoSDKRecordingHelper` (Zoom Video SDK for Linux)**

`IZoomVideoSDKRecordingHelper` is the Recording Helper, obtained with `getRecordingHelper()`, and it controls cloud recording. In the singleton-hierarchy guide of the partner-built Zoom plugin (anthropics/knowledge-work-plugins), `startCloudRecording()` is called only after `canStartRecording()` returns `ZoomVideoSDKErrors_Success`. The helper also offers `stopCloudRecording()`, `pauseCloudRecording()`, `resumeCloudRecording()` and `isCloudRecording()`. Status updates reach the application through `onCloudRecordingStatus()`, implemented in the delegate that receives SDK callbacks.

```cpp
IZoomVideoSDKRecordingHelper* rec = video_sdk_obj->getRecordingHelper();

ZoomVideoSDKErrors canRecord = rec->canStartRecording();

if (canRecord == ZoomVideoSDKErrors_Success) {
    rec->startCloudRecording();
}

rec->stopCloudRecording();
```